The escalation format in the `/draft-response` skill of Anthropic's customer-support plugin starts with a header line naming the customer and summarizing the problem, followed by six fields. Urgency takes one of three levels, and History is kept to 2-3 sentences of background.

```
ESCALATION: [Customer Name] — [One-line summary]

Urgency: [Critical / High / Medium]
Customer impact: [What's broken for them]
History: [Brief background — 2-3 sentences]
What I've tried: [Actions taken so far]
What I need: [Specific help or decision needed]
Deadline: [When this needs to be resolved by]
```